Grant-rfp-writer, a skill in Anthropic's small-business plugin, gives Claude a task for the moment a grant or contract is awarded. Claude is told to put every reporting date, drawdown deadline and renewal date on the calendar, each with lead time. The pattern the skill warns against is celebrating when the award is announced and closing the file.